**Questions about running Claude's code execution tool in batch jobs**

The code execution tool lets Claude run Bash commands and edit files in a sandboxed container that Anthropic hosts. These answers concern jobs that send many such requests, for instance with `claude-opus-5-6` and the tool type `code_execution_20250825`.

**Does the tool work in the Messages Batches API?**
Yes. A batch request can list the code execution tool just as a regular Messages API request does.

**Do its tool calls cost a different amount in a batch?**
No. A code execution call made through the Messages Batches API carries the same price as the same call in a regular Messages API request.

**What is that price based on?**
For a request that includes neither `web_search_20260209` nor `web_fetch_20260209` (nor a later version of either), the basis is execution time. Execution time is tracked apart from token usage, and it has a 5-minute minimum.

**Is any of that time free?**
Every organization gets 1,550 hours per month at no charge. Hours past that allowance cost $0.05 USD per hour, per container. An organization whose containers are billed for 2,000 hours in one month pays for 450 of them, which comes to $22.50.

**Where does a response show that the tool was used?**
The `usage` object holds a `server_tool_use` object next to the token counts, and its `code_execution_requests` field reports code execution usage:

```json
{
  "usage": {
    "input_tokens": 105,
    "output_tokens": 239,
    "server_tool_use": {
      "code_execution_requests": 1
    }
  }
}
```